**Where the Microsoft Graph token lives in Claude for M365**

No Anthropic endpoint, `pivot.claude.ai` included, ever receives the Microsoft Graph access token that Claude's Office add-in uses. It stays on the user's machine and goes out in direct calls to `graph.microsoft.com`. Normally it is cached in browser local storage by the Microsoft Authentication Library (MSAL). New copies are held in memory only when a Claude for Outlook member is signed in with an organization that manages the add-in from the Enterprise Admin Console. The mechanism that delivers the token is Nested App Authentication, in which the Office host acts as broker for the add-in.